**Q: How do we get the Claude Desktop app onto everyone's machine for our Cowork launch? Does IT have to push it?**

IT doesn't have to. When planning a Claude Cowork rollout, you decide between two approaches for the Claude Desktop app: push it through MDM (mobile device management), or have users install it themselves. If you deploy centrally, bring your MDM admin onto the rollout team early. Also plan your communications so users know to install the app before launch day. The desktop app matters because Cowork requires it for work on local files, desktop applications, or the browser.